Rejection at creation time is what happens on Claude Platform on AWS when a Claude Managed Agents session pairs a self-hosted environment with one particular resource. Running that session on a cloud environment avoids the problem. First-party Claude Managed Agents accepts the pairing on either environment type. The resource in question is a memory store, so on Claude Platform on AWS any session that needs one belongs on a cloud environment.